Thinking has two limits that Claude API developers should know. First, it does not improve every answer: its benefit is greatest when an answer depends on steps and small for a lookup or a short label. Second, it supplies no new facts. Thinking is work Claude does before answering, and a fact that Claude lacked before that work is still lacking after it.